**Self-test: preparing inputs for a Claude app eval**

These questions concern the `/claude-api build-eval` workflow, in which an eval (inputs, a runner and a grader) is built for a Claude-powered app and the app's owner approves the inputs. Answers follow each question.

**1. Eval A has 25 cases run twice. Eval B has 50 cases run once. Which pass-rate is noisier?**
Neither, by the approximation `1/sqrt(n·reps)`, where `n` is the number of cases and `reps` the repetitions per case. Both products are 50, which gives about ±14 points.

**2. A markdown review file holds only one section per case, each with its input in a fenced block. What is absent?**
The overview table that comes first, with columns for `id`, `tags`, `expected` and the path of any attached file.

**3. A case pasted from a log contains a line of five backticks. What is the shortest backtick fence that holds it safely?**
Six. The fence has to exceed the longest run of backticks in that case's text; otherwise a line inside the case can close the block before the case ends.

**4. Another case contains no backticks at all. Must it use six as well?**
No. The requirement is relative to each case's own text, so an ordinary three-backtick fence is already longer than any run in it.

**5. The owner skims the file and writes, "Mostly right, but the non-English requests are missing." May grading work start while those cases are being added?**
No. A qualified reply does not count as approval. The missing cases go in, the owner sees the revised set, and work continues after a plain yes.